`index` is the number that ties each content block event in a Claude Messages API stream to its block, which lets one message carry prose and a tool call together. In a `claude-opus-5` weather response, index 0 is a text block whose `text_delta` events spell out "Okay, let's check the weather for San Francisco, CA:". Index 1 is the `tool_use` block for `get_weather`. A `ping` event also shows up among the events of the text block; streams may include any number of them.